**No lower tier for signature failures**

A running-coach app's triage guide ranks log-checking errors by signer: a bad signature from the long-standing key pages someone, while one from a newer key is filed as "probably teething trouble." That ranking should be removed.

For the Access Transparency transparency log (beta, Compliance API), the rule is the same for every key. A checkpoint, the signed statement that commits to all entries so far, counts as a verification failure when it fails the signature check. Report it to your Anthropic account representative or to Anthropic support at https://support.claude.com.

This is separate from lines a verifier is meant to pass over. A signature line whose name is not your log's origin, or whose key hash you do not hold, is ignored. The guide needs one entry for a failed check, with those two reporting routes.